Scope decides where a timeout or retry count goes in Python code that calls the Claude API. A value intended for the client as a whole is passed at construction, as in `anthropic.Anthropic(timeout=20.0)`, and `max_retries` can be set the same way. A value intended for one request should leave the client as it was. The Anthropic Python SDK handles that case with `with_options()`:

```python
client.with_options(max_retries=0).messages.create(
    model="claude-opus-5-6",
    max_tokens=1024,
    messages=[{"role": "user", "content": "Hello"}],
)
```